**Q: I'm new to these plugins, so apologies if this is basic. Do I have to type the exact words "deal flow digest" for the S&P Global funding-digest skill to start?**

No exact phrase is required. The funding-digest skill in the S&P Global plugin (in Anthropic's anthropics/financial-services repository) is meant for requests for a deal flow summary, weekly recap, funding digest, transaction roundup or capital markets briefing. Its listed triggers include "deal flow digest", "weekly funding recap", "deal roundup", "what happened in [sector] this week" and "capital markets update". Beyond those, it covers any periodic briefing request about deals, raises or rounds. A message such as "Summarize recent funding activity" or "What deals closed in [sector/companies] recently?" also matches the patterns it lists.